A cap of 64 characters, a minimum of 1, and an alphabet of letters, digits, underscores, dots, and hyphens define how the inputs of a custom tool may be named in Claude Managed Agents (beta). This differs from the rule for the tool's own `name`, which allows up to 128 characters and does not include dots. The 64-character rule covers the property names in `input_schema`, including schemas taken from a wrapped MCP server.